For a month, a junior engineer at a travel company has put off writing tests for his itinerary-planning agent. He feels he cannot start until he has designed flawless scenarios with unarguable right answers.

Jack Hayford, engineering lead for Outtake's agent platform, recognized this hesitation. Outtake built the Recon Agent, an autonomous cyber investigator, on Claude, and integrated evals (repeatable, graded checks of agent runs) from the start. In Anthropic's July 22, 2026 article, Hayford said some engineers feel apprehensive about building evals "because it's like this idea of building a perfect case." His view is that building some version of evals from the very beginning makes a team build the agent faster, regardless of how official or "perfect" those evals are.

By Hayford's reasoning, the travel engineer should write a rough set of checks now and use them while he develops the agent.